A developer polls the status of a Claude Managed Agents session, waiting for it to say that something went wrong, and that value never appears. The list of statuses is limited to `rescheduling`, `running`, `idle` and `terminated`, with no entry for errors. Errors travel on a different channel, the session's event stream, which carries the output of the conversation. The fix is to read that stream and look for events named `session.error`.